**Two resource types, nothing else**

To be sure Terraform removes only access and not your data, scan the plan it prints when you retire an Amazon S3 bucket from Enterprise Frontier Safeguards (EFS, a Claude Platform beta). Each entry has to be one of two types, `aws_iam_role` or `aws_iam_role_policy`. With that verified, enter `yes`. The removal command from your Terraform file's header also prints warnings that mention `-target`, which are normal for this step.